A customer of a warehouse-inventory tool holds its own Amazon S3 bucket and asks two things about the stored transcripts: how Anthropic's transcripts role removes them, and whether that role can open them. The Terraform setup file for Enterprise Frontier Safeguards (EFS) on Claude Platform settles both in the policy `anthropic-efs-transcripts-<bucket_name>`.

Removal runs under a dedicated source identity, the purpose label set when the role is assumed: `anthropic-efs-transcripts-removal`. With it, `TranscriptsRemovalListsVersions` allows `s3:ListBucketVersions` for the prefix `transcripts/*`, and `TranscriptsRemovalDeletesVersions` allows `s3:DeleteObjectVersion` on objects across `transcripts/*`. Both statements test `aws:SourceIdentity` with `StringEquals`, so they apply to that identity alone.

As for opening transcripts, `s3:GetObject` appears nowhere in this policy, under any source identity. The developer can report that the policy covers writing, listing versions and deleting, with no object read.